The inventory-planner skill in Anthropic's Small Business plugin prefers Shopify as its data source. From Shopify it pulls three things: orders with their line items over a lookback window of at least 90 days, extended to 400 days if seasonality is in scope; inventory levels per variant per location; and the product and variant records, which supply cost, price and vendor.